**Q: I assumed the beehiiv connector for Claude has nothing for images or ad reporting, so I'd have to handle those elsewhere. Is that so?**

That assumption is mistaken. The tool list of the beehiiv connector in the Claude marketplace includes `generate_image` and `get_ad_report`. It also includes four other tools outside the areas of posts, automations, podcasts and community: `discover_publications`, `duplicate_product`, `get_asset` and `get_author`. Of these six, three begin with `get_` and refer to an ad report, an asset and an author. The remaining three names refer to discovering publications, duplicating a product and generating an image.